**Q: Once we build a Claude Code self-hosted environment, how do developers choose it? Do I register it separately for web, desktop and mobile?**

You set it up once, and it appears on every supported surface. When a developer starts a Claude Code cloud session (a session that runs somewhere other than their own machine), the session-start UI shows an environment picker. That picker lists Anthropic-hosted environments alongside any environments your organization has created, and choosing yours sends the session to your infrastructure.

The single setup holds whether you keep your runners, the programs that execute sessions, running yourself or let the autoscaling orchestrator start them. Self-hosted environments are in public beta on Team and Enterprise plans and are off by default.